Ines, a technical writer who uses the Anthropic SDK for Python at her day job, spots a paragraph in its guide that she thinks reads badly. She clones the GitHub repository anthropics/anthropic-sdk-python expecting to edit a Markdown file and send a pull request, but she isn't sure that is the right route.

The repository's CONTRIBUTING.md answers this directly. The documentation for the SDK lives at platform.claude.com/docs/en/api/sdks/python, and the way to suggest changes to it is to open an issue. The README points to the same address as the place where full documentation is available. So Ines opens an issue, names the passage on platform.claude.com/docs/en/api/sdks/python, and describes the wording she would prefer.